**Resuming paused JWKS polling**

The Claude API pauses polling of a federation issuer's JSON Web Key Set (JWKS) on its own, where a federation issuer means an external OIDC identity provider trusted by the organization. An administrator can switch polling back on after such a pause through an update request, but the same field cannot switch it off, because `true` is refused. To resume, POST to `/v1/organizations/federation_issuers/{federation_issuer_id}`, the Update Federation Issuer endpoint, and give the value `false` to the body parameter `jwks_polling_disabled`.